**A 400 error after rebuilding a resuming request**

Code that rebuilds a request body before resuming a Claude turn can be rejected even when the edit looks harmless, since reordered keys may be treated as a change. An altered block, user profile or beta header can trigger the same rejection, as can a `max_tokens` value that is too low. The API does not start the turn over, and the same token can be sent again once the request is fixed. The code returned is `resumption_request_changed`, and it reflects the rules on which fields can change in Resumable Messages (beta, header `resumption-2026-10-08`).